**Q: The Spotify Ads API plugin shows "Verified" in the Claude marketplace. I take that to be about who the developer is. Correct?**

Yes, that reading is right. "Verified" is a developer tier in the Claude plugin marketplace, and the Spotify Ads API plugin carries it. The marketplace defines the tier this way: "Verified plugins come from developers whose identity Anthropic has verified." So for this plugin, which manages Spotify ad campaigns, audiences, assets and reporting through natural language, the label tells you that Anthropic has verified the identity of the developer behind it.